Remove Slack Channel is a beta Claude API endpoint that removes a Slack channel from Claude Tag.

```
DELETE /v1/organizations/claude_tag/slack_channels/{id}
```

The channel's stored settings and its Bundle Targets are deleted at once. Afterwards, in the background, the removal deletes the channel's sessions and their transcripts, its memory, its routines and the artifacts published from it. None of this can be restored. The channel in Slack, along with its messages, is unchanged.